**Stored agent ID: created in setup, read on every request**

The stored agent ID is the value that links setup code to request code in Claude Managed Agents. Agents are persistent, so `client.beta.agents.create` runs once and the application saves the ID that it returns. Each later `client.beta.sessions.create` call in Ruby passes that saved ID. In production, `agents.create` belongs in setup and must stay out of the request path.

```ruby
# Request path: both IDs were saved during setup
session = client.beta.sessions.create(
  agent: stored_agent_id,
  environment_id: stored_environment_id
)
```